**Seeing whether a session's outcome was satisfied**

Whether an outcome in a Managed Agents session was met shows up as a `result` value such as `"satisfied"`, accompanied by an `explanation`. The same record has the outcome's `description`, an `outcome_id` like `outc_011CZkZRSw2kEfs6ncTVmjxP`, an `iteration` number and a `completed_at` timestamp. Records of this kind have `type: "outcome_evaluation"` and are held in the `outcome_evaluations` array that the Claude API's beta Get Session endpoint returns.